Anthropic's data use terms can apply to a customer even when the subscription was made through AWS. That happens under a marketplace model in which AWS processes only part of the picture, namely billing and identity metadata, while the inputs sent for inference and the outputs returned have Anthropic as their data processor. The offering built this way is Claude Platform on AWS.